`devexpress-blazor-grid` is the skill in the DevExpress Blazor Components plugin (Claude marketplace) that builds and configures the DevExpress Blazor Grid. The plugin's listing describes that component, `DxGrid`, as "a full-featured data grid for Blazor Server, WebAssembly, and Hybrid apps." The skill is used when binding tabular data from sources such as `IEnumerable`, `IQueryable` and EF Core.